A backend engineer at a logistics company is writing a switch statement for the content blocks that Claude's API labels as incomplete. He wants one branch for every kind and needs the full list so that nothing falls through to an error.

The Claude beta Messages API defines `BetaIncompleteContentBlock` as a union, meaning any value of it is exactly one of several block types. There are five members:

- `BetaIncompleteTextBlock`
- `BetaIncompleteThinkingBlock`
- `BetaIncompleteToolUseBlock`
- `BetaIncompleteServerToolUseBlock`
- `BetaIncompleteMCPToolUseBlock`

His handler therefore needs five branches: one for text, one for thinking, and three for tool use. The tool-use cases are separate types, so a single branch for `BetaIncompleteToolUseBlock` does not cover the server tool or MCP tool variants. The first three carry the `type` values `incomplete_text`, `incomplete_thinking` and `incomplete_tool_use`.